**Saving the print files while stopping the code**

A print-on-demand shop's layout agent runs on self-hosted Claude Managed Agents on Kubernetes. Its sandbox looks compromised, but `/workspace` holds poster proofs. The developer's instinct is to remove every object tied to the session.

He should delete only the pod. The `/workspace` volume goes with the `sandbox` object on GKE, and with the `sandboxclaim` and `sandbox` objects on other Kubernetes, so deleting those takes the files along. After pausing the session's agent, he sets `SANDBOX` to the session's sandbox name and `POD` to the pod's name where the two differ, then runs:

```bash
kubectl -n cma delete pod "${POD:-${SANDBOX:?}}" --grace-period=1
```

A replacement pod can start after the delete, and the old pod can run until the command returns. He leaves out `--force`, which hides the pod without stopping it, and also stops any `Terminating` pod of the session.